Between a bench computer, an office laptop and his phone on the train, a chemistry graduate student keeps picking up the same research questions. He wants research help in the chats he already has with Claude, without a separate program tied to one machine.

The current Claude Science fits this. It is part of Claude, and it adds tools for scientific research to chats in Claude on web, desktop, and mobile. He opens it in a chat, whether on claude.ai, in the Claude desktop app, or on mobile. To check whether it is on, he goes to claude.ai/science. If his account is on a Team or Enterprise plan and he can't add it, he should ask an Owner. He should not look for the standalone Claude Science desktop app, which was a different product and has closed.